**Q: Wouldn't the speed-to-lead digest be easier to follow if it listed inquiries in the order they arrived?**

A: The skill warns against exactly that. In Anthropic's Small Business plugin, speed-to-lead says its digest, the summary for scheduled runs, must not become an unsorted list of everything that happened. The reasoning is about how owners read: they look at the first section and act on it. If hot leads, the ones that need the owner now, are buried in a chronological list, the skill considers the digest to have failed at its only job.

The rule is "Hot first, always." It holds even when the hot section is the only one with anything in it.